**Q: What columns does the import sheet from the TRES third-party contacts export have?**

It has three columns: Contact Name, Contact Address and Contact Tag. The `tres-export-3rd-party-contacts` skill, part of the TRES Finance plugin for Claude Code, gathers external addresses that haven't been named yet and writes them to an XLSX workbook. The tab called "Contacts" is built to match the TRES contacts import template exactly, which makes it import-ready once it has been labeled. Extra information such as network and transaction volume is kept out of that sheet and placed on a second tab, "Address details".